**Q: Who runs the MCP Tasks and Events Working Group?**

The charter of this Model Context Protocol (MCP) working group names four Leads, each with a term listed as "Initial":

- Clare Liguori of Amazon Web Services, whose GitHub handle is @clareliguori
- Peter Alexander, whose GitHub handle is @poita, with no organization listed
- Luca Chang of Amazon Web Services, whose GitHub handle is @LucaButBoring
- Caitie McCaffrey of Microsoft, whose GitHub handle is @CaitieM20

Two of the four come from Amazon Web Services and one comes from Microsoft. The group they lead develops MCP Tasks and defines how servers proactively notify clients of state changes.